A support lead at a hardware startup, Owen, sees that his Discord forum is full of posts titled "help" with little detail. He wants to write a well-formed post about a common setup problem, with a clear title, sensible labels and questions that keep the discussion moving.

For forum writing, Discord Messages Skills by Automations.app offers `discord-forum-post-design`. The plugin is listed in the Claude marketplace and was developed by Automations.app with no Discord affiliation. This skill drafts four parts of a Discord forum post: the title, the first message, useful tags and follow-up questions. Its purpose is organized community discussions and support, so it fits Owen's troubleshooting post as well as an open discussion topic. Owen takes the drafted parts and creates the post himself, since the plugin neither connects to an account nor sends anything.